Supplement mode, in the study-plan skill of Anthropic's claude-for-legal Law Student plugin, keeps a student's commercial prep course as the primary curriculum. The daily schedule is lighter and adds only extra MBE drilling on weak subjects, targeted essay practice and flashcard loops on missed topics. It neither duplicates the course's coverage nor rebuilds its calendar. The skill also writes an entry in the plan's `confidence_flags` block noting that the plan assumes the student is on track with the course, and asking the student to report falling behind so the plan can be redone.